# Retrying component downloads in Claude Desktop on 3P

Claude Desktop on third-party (3P) fetches two components from `downloads.claude.ai` whenever a device lacks the versions the app needs. One is the VM workspace bundle. The other is the Claude CLI binary, the agent helper that runs chats, tasks, and Code sessions. When an earlier attempt was merely interrupted, one more attempt is enough, and each component has its own triggers.

**The workspace bundle.** The user starts a new attempt by starting or opening a task, or by clicking **Retry** on the message **Couldn't download Claude's workspace**. A restart of the app also triggers the download when the Claude tab is on, except where `disableAutoUpdates` is set to `true`.

**The Claude CLI binary.** Beginning a new conversation or task starts another attempt. From Claude Desktop 4.23118.0 onward, clicking **Import** in the claude.ai import wizard does so as well. A restart triggers this download too, unless `isClaudeCodeForDesktopEnabled` is `false`, the value that turns Code off.

The two restart conditions depend on different keys. `disableAutoUpdates` governs the workspace attempt, and `isClaudeCodeForDesktopEnabled` governs the CLI attempt.

**When retrying is not enough.** A message that comes back unchanged on every attempt usually points to a proxy, secure web gateway, or web filter sitting between the device and `downloads.claude.ai`. Such equipment fails in three ways: it blocks the app's requests, it ends the transfer partway, or it answers with its own page instead of the file. The workspace bundle is more than 1 GB. A less common cause is on the device itself, where security software locks or quarantines the downloaded files.